`'ask'`, as the value of `$event->evaluatedPermission` in the PHP SDK, marks a Claude Managed Agents tool call (beta namespace) that is paused until the client decides. The check applies to both `agent.tool_use` and `agent.mcp_tool_use` events. Two permission policies lead to it: `always_ask`, and `auto` in cases where that policy reaches no determination about the call.

```php
if (in_array($event->type, ['agent.tool_use', 'agent.mcp_tool_use'], true)
    && $event->evaluatedPermission === 'ask') {
    // paused for your decision: send an allow or deny confirmation
}
```